**Q: Is there a sensible checklist for comparing a rejected JWT against my Anthropic federation setup? I have the raw token in a shell variable.**

For Workload Identity Federation (WIF) on Claude Platform, begin by decoding the payload of the assertion, which is the identity provider's JWT that you sent:

```bash
jq -rR 'split(".")[1] | gsub("-";"+") | gsub("_";"/") | @base64d | fromjson' <<< "$JWT"
```

With the claims visible, work through these checks in order:

1. `iss` against the registered issuer.
2. `aud` against the federation rule.
3. `sub` and each entry in the rule's `claims` map.
4. The time claims `exp`, `nbf` and `iat`.
5. Reachability of the JWKS, the issuer's set of public signing keys.

The authentication history in the Claude Console usually names the failed step, so look there before doing this manually.